The day before launch, an engineer on an invoice-extraction service proposes copying the Claude setting that worked well for the company's marketing copy tool. Both run on Claude Sonnet 5.5, so the shortcut looks safe. The setting in question is effort (`output_config.effort` in the Messages API), which trades thoroughness against token use. Its impact varies by task type, so a level proven on ad copy has not been shown to work for invoices. The engineer should evaluate performance on the actual use case before deploying, for example by running sample invoices at `low`, `medium` and `high` and comparing the results. A model change calls for the same care: Claude Sonnet 5.5's levels are calibrated differently from Claude Sonnet 5's, so a fresh effort sweep on evals should replace a carried-over setting.